A ticket triage script sends Claude independent one-shot requests: a long fixed routing manual, then a timestamped ticket. The developer enabled reuse with a single request-level setting and sees no savings.

That setting is automatic caching, a top-level `cache_control` field in the Messages API. It puts the breakpoint on the last cacheable block. Here that block is the ticket, which differs every time, so the stored prefix hash never matches again. An explicit breakpoint on the last static block suits this structure instead. In the Python SDK:

```python
client = anthropic.Anthropic()

response = client.messages.create(
    model="claude-opus-5-6",
    max_tokens=1024,
    system=[
        {
            "type": "text",
            "text": "<routing manual>",
            "cache_control": {"type": "ephemeral"},
        }
    ],
    messages=[{"role": "user", "content": "09:14 Printer offline on floor 2"}],
)
```

The top-level field is gone, and the entry now ends at the manual, which later tickets share. Automatic caching is best suited to multi-turn conversations with a growing history.